# State, Teardown and Versions in a Zoom Meeting SDK Linux Integration

A Linux application that embeds the Zoom Meeting SDK has work left to do after it joins a meeting. The preflight runbook for this SDK, part of the Zoom plugin for Claude in Anthropic's knowledge-work-plugins repository, reflects that in its sequence. It confirms the integration surface, then the required credentials, then the lifecycle order. Event/state handling is the fourth check and cleanup and upgrade posture is the fifth, after which come the quick probes and a fast decision tree.

The fourth check concerns behavior during the meeting. Changes in meeting or session state should be correlated with the identity and role of the participant. Two kinds of transition, reconnecting and the waiting room, call for explicit handling. Handlers of every style, whether callback, promise or event, should be kept idempotent, which means that running one again causes no duplicate action.

The fifth check covers the end of a meeting and the life of the app across releases. The application should leave the meeting and release SDK resources cleanly, and it should remove its listeners and subscriptions when the component or app is torn down. For upgrades, the runbook says to "Re-check quarterly version enforcement windows before release updates."

Versions matter in a second way. The runbook cautions that "SDK/API names can drift by version," and its remedy is to validate current names against the docs or raw docs before release. A team preparing an update therefore has two version-related tasks: confirming the names and reviewing Zoom's quarterly enforcement windows.